**Q: Desktop settings come from our Claude apps gateway. All devices are past 19.28495.0. New key names or old?**

Use the old ones on the gateway. Six Claude Desktop on 3P managed-configuration keys have both a newer name and an earlier `cowork...` name, and a Claude apps gateway passes a newer name on without checking its value.

In the settings the gateway serves, write `coworkEgressAllowedHosts`, `coworkSessionRetentionDays`, `coworkVmDiskSizeGB`, `coworkVmIpv6Enabled`, `coworkEDRIntegration` and `coworkEDRIntegrationVendor`, rather than `allowedEgressHosts` and the other newer names. Your updated devices will still pick them up, because Claude Desktop 19.28495.0 and later read both names, and the earlier names have no end date.